Where does an admin look after a pipeline has modified a team's set of access for Claude in Slack? That set is a Bundle, and a change to a Bundle records events. Those events are found in the Claude Tag Activity Feed. Pipelines of this kind use the Claude Tag API, a beta restricted to Claude Enterprise organizations, with a key that holds the `write:claude_tag` scope to make changes.